Powerful models that would not compromise company or customer data were a requirement for an AI vendor trusted by thousands of automotive dealers, its Chief of Staff Benjy Kest said. He reported that the information security (InfoSec) and Legal teams came away particularly impressed with Anthropic. Engineers showing colleagues their Claude Code work had started the push outside product development. As of Anthropic's case study, the company, Impel, has more than 400 Claude Enterprise seats covering both engineering and knowledge work.